**The Claude Tag API's two jobs: changing and auditing settings**

The Claude Tag API, a beta for Claude Enterprise organizations, changes how Claude behaves in a Slack channel or workspace, and it audits Claude Tag settings by showing which ones apply and where each comes from. This Python SDK request sets up a channel and stores its instructions:

```python
client = anthropic.Anthropic()

channel = client.beta.organization.claude_tag.slack_channels.create(
    slack={"workspace_id": "T01ABCD2EFG", "channel_id": "C05HJKL6MNP"},
    settings={"instructions": "Answer in the language of the question."},
)
```

If the channel is already set up, the request replaces the settings sent and keeps the others. In the response, `settings` holds only what the channel stores, and `sources` names the level each stored value comes from.